At a 3D printing shop, an agent prepares customer models for printing by following a skill, a set of written instructions that dictates every step and setting. It was tuned for an older model. Under Claude Fable 5 the results on unusual parts disappoint, and the owner dreads rewriting the instructions by hand whenever a new material arrives.

Two things about Claude Fable 5 apply here. Skills developed for prior models are often too prescriptive for it and can degrade its output, so the rigid steps deserve review, and removal should be considered where default performance is better.

Claude Fable 5 is also good at updating skills as it works, drawing on what the current task teaches it. The owner can trim the skill, then ask the agent to revise it during a job when a print reveals something the instructions lacked.